"Gets orders" is the entire explanation that Priya, a freelance developer, attached to a function in her client's furniture shop assistant on the Claude API. Rereading it a week later, she cannot tell whether it covers one order or many, or in which situations it applies.

The field to improve is the tool's `description`, the part of a Claude API tool specification that is crucial for helping Claude understand when to use the function. Best practice is to aim for 3-4 sentences that explain what the tool does, when Claude should use it, and what kind of data it returns. Priya rewrites hers: "Looks up a single furniture order by its order number. Use it when a shopper asks where an order is or what it contains. Returns the items, the shipping status and the expected delivery date."